**Task budget, session budget and token counting**

A task budget is measured in tokens and tells Claude its allowance for a full agentic loop, so it can plan and finish before the budget is gone. A session budget is a hard spending limit in US dollars on a single session, calculated at public list prices; in Managed Agents the amount is given in cents, so "500" is $5. Token counting is separate from both and reports a message's token count before it is sent to Claude.